A freelance developer is building two things in Claude Code: a notifier that sends mail through an API, and a crawler. Both mention her account email as a sender, yet only the crawler's call is refused.

The difference is how Claude Code's privacy mod recognises a `From` header, one of the words that declare who is calling. The mod refuses a call when such a word appears with the address. `FROM_FLAG` matches the command-line form:

```
-H "From: ..."
```

`FROM_KEY` matches a quoted `"From"` key, but for the account's address only after the word `headers`. Her crawler puts `"From"` inside its `headers`, which identifies the client to the site. The notifier puts `"From"` in a mail API's body with no `headers` before it, so that key does not count and the body passes.